`ant organization:federation:rules` is the `ant` CLI command group for Workload Identity Federation (WIF) rules, which bind an issuer to a service account. Two sibling groups cover the rest of WIF administration in Anthropic's Admin API, and each of the three has a Python SDK counterpart. All of them need an `org:admin` OAuth access token.

```
ant organization:federation:rules      client.organization.federation.rules
ant organization:federation:issuers    client.organization.federation.issuers
ant organization:service-accounts      client.organization.service_accounts
```